Hours of a seller's day often go to preparing for meetings or following up after them, according to Anthropic, because the needed information sits in four places (Salesforce, email, call recordings, and Slack) and has to be gathered manually. Anthropic's answer is to have Claude handle this administrative work, with Salesforce updated after the seller gives approval. The plugin that does this is Salesforce in Claude, released in beta.